**Moving a Go service from `bedrock-runtime` to `bedrock-mantle` on Amazon Bedrock. What changes in my Anthropic SDK code?**

The import stays the same, and the function you call changes:

```go
import "github.com/anthropics/anthropic-sdk-go/v2/bedrock"
```

On `bedrock-runtime`, the Anthropic Go SDK offers `bedrock.WithLoadDefaultConfig(ctx)` and `bedrock.WithConfig(cfg)`, both meant for the `InvokeModel` API, so your service uses one of those today. On `bedrock-mantle`, the function to use is `bedrock.NewMantleClient`, which streams over SSE (server-sent events). The endpoint is what determines the choice, so any code that stays on `bedrock-runtime` keeps its current function.